A furniture retailer's organization already calls the Claude API with zero data retention (ZDR). Its developer wants the room-planning assistant to show shoppers brief progress lines while Claude reasons, and checks first whether that addition is eligible for ZDR.

It is. Thinking titles, the beta feature that streams a short description of Claude's current work, are ZDR eligible, although restrictions apply to Covered Models, so the developer should check whether the chosen model is one of them. The eligibility applies to the `/v1/messages` endpoint with `display: "titles"`. To turn the feature on, the assistant streams its Messages API request, sets `thinking.display` to `"titles"`, and includes the `thinking-display-titles-2026-12-01` beta header. HIPAA is a separate matter: titles aren't eligible for it, and HIPAA-enabled organizations get a 400 error when they send the header.